Claude Sonnet 4.6 was the model Pressmaster used for most of its content generation at the time of Anthropic's case study on the startup. Pressmaster CEO Raoul Plickat gave the reason: "it provides a strong balance between quality, speed, and cost efficiency, and it performs extremely well in creative and narrative contexts." The assessment is Plickat's own, drawn from a product that generates thought leadership content for founders and executives.